`data.deployment_run_id` is the field in a `deployment_run.*` webhook event from Claude Managed Agents (beta) that holds the ID of a deployment run, the record of one trigger attempt of a scheduled deployment. That ID fills the path parameter of GetDeploymentRun, which returns the single matching run:

```
GET /v1/deployment_runs/{deployment_run_id}
```